**The callback just arrived for a logged-in user who's adding Sign in with Claude. How does my handler differ from a normal sign-in?**

Before exchanging the code, check that the account ID you stored when the flow began is still the account logged in to this browser's session. If it isn't, or no one is logged in, redirect to an error page and don't exchange the code.

After validating the ID token, skip the email lookup and store its `sub` claim, the user's ID in your app, on that account. Show an error instead if another account already has that `sub`. After linking or showing an error, delete the stored account ID, `state`, `nonce` and code verifier so nobody can reuse them. The service is in beta.